**Which package to install for Claude on Foundry**

Tomás is preparing a fresh virtual environment for a museum's exhibit-label tool, which will call Claude through the museum's Foundry resource. He has spent ten minutes searching for a specially named Foundry package to add to the project and has found nothing he trusts.

The package he needs is the Anthropic Python SDK itself, published as `anthropic`. Its Foundry client, `AnthropicFoundry`, is imported straight from that package. Tomás installs it with pip:

```bash
pip install anthropic
```

At the top of his Python file, he imports the client class:

```python
from anthropic import AnthropicFoundry
```

`AnthropicFoundry` is the class to use with Foundry in place of the `Anthropic` class. With the import working, Tomás can create a client by passing an `api_key` and the `resource` name of the museum's Foundry resource.